**Q: The Anthropic Python SDK lets me create RBAC groups, so I assumed `rbac_roles.create()` exists too. How do I call it?**

There is no such method. The Anthropic Python SDK exposes RBAC (role-based access control) roles through read methods only, in beta under `client.beta.organization.rbac_roles`. You can fetch one role with `retrieve(rbac_role_id)`, which calls GET /v1/organizations/rbac_roles/{rbac_role_id} and returns a `BetaRBACRole`. You can list roles with `list(**params)`, which calls GET /v1/organizations/rbac_roles and returns `SyncPageCursor[BetaRBACRole]`. The SDK offers no create, update or delete method for roles, unlike `rbac_groups`, which has all three.

```python
roles = client.beta.organization.rbac_roles.list()
role = client.beta.organization.rbac_roles.retrieve(rbac_role_id)
```